**Q: New to the Claude Agent SDK. Where do I get the ID I need to pick up a conversation again later?**

Every interaction with the SDK either creates a session or continues one, and the session ID is what you save in order to resume. The place that works in both Python and TypeScript is `ResultMessage.session_id`, on the result message that ends the loop.

The ID is also available on the init `SystemMessage`, but its location differs. TypeScript exposes it as a direct field on that message, while Python nests it inside `SystemMessage.data`.

If you use `ClaudeSDKClient` in Python, it handles session IDs automatically across multiple calls.